One shell script has to do two things with a Claude Managed Agents session (beta): hold an event stream open and send a message while it stays open. With Anthropic's `ant` CLI at version 2.14.1 or newer, plus `jq`, a file descriptor fed by process substitution solves this. The steps are open, wait, send, read and close, and the first and last look like this:

```sh
exec {stream}< <(ant beta:sessions:events stream --session-id "$SID" \
  --transform '{type,text:content.#(type=="text").text,err:error.message}' --format jsonl)
# wait, send the message, read events from "$stream"
exec {stream}<&-
```

The whole sequence is called the interactive session loop.